A freelance developer is starting a tool that manages MCP tunnels for a retail client, and a colleague has sent him a snippet that retires certificates under `/v1/organizations/tunnels`. Copying it would tie a brand-new project to a route that is going away. The snippet uses the Claude Admin API's beta Archive Tunnel Certificate endpoint, which is deprecated and will be removed after a migration window.

New integrations should use `/v1/tunnels` on the Claude API instead. Requests there need the current beta header:

```
anthropic-beta: mcp-tunnels-2026-06-22
```

They also need a WIF token carrying the `workspace:manage_tunnels` scope. The snippet's older pairing, `mcp-tunnels-2026-05-19` with `org:manage_tunnels`, is meant for existing integrations during the migration window, so he builds on the newer header and scope from the first request.